**I'm writing a one-pager for management on Enterprise Frontier Safeguards. What usage restrictions should I list?**

Start by noting that Enterprise Frontier Safeguards (EFS) on Claude Platform on AWS is in beta and open only to eligible organizations. Then list three limits:

1. **Internal use only.** EFS is for your organization's own use, unless Anthropic approves your company to offer EFS to your customers.
2. **No HIPAA readiness.** An organization with HIPAA readiness turned on can't get EFS.
3. **Program conflicts.** Some Anthropic access programs can't be combined with EFS. The Cyber Verification Program can be. Tell your Anthropic account team or Anthropic support which programs your organizations use.

If Anthropic hasn't approved your organization yet, applying for EFS comes before accepting the terms.